# Shift handover: restore in progress, sandboxes still stopped

**System:** self-hosted Claude Managed Agents on Kubernetes. The database backup is restored and only the servers are running. Workers, applications and dispatchers remain stopped.

**Already done.** Before the restore I read every page of this endpoint as an administrator:

```
GET /v1/agents?include_archived=true
```

I noted each agent whose `status.type` was `pausing` or `paused`, and read the list again just before stopping the servers, as Kubernetes deployments require. A server was running, so no fallback was needed. With none running, we would have started the new release's servers first, and read the list after the restore only if they couldn't start.

I have paused each noted agent again, repeated the forced stops and revoked keys again. A list read only after the restore would have lacked later pauses, and we would have had to pause every agent, archived ones included.

**Left for you.**

1. Archive each session that ended after the backup, and delete again each session that we had deleted.
2. Expect refusals. A `running` session refuses both archive and delete, and an `idle` session with a queued message can refuse the archive. Pause the session's agent and retry when the agent is `paused`. Interrupting the session instead can let the agent answer a queued message again.
3. If you pause an agent only for this cleanup, and it is one that we neither noted nor archived, unpause it after the last archive and delete.
4. Copy the `/workspace` files of the sessions that you just archived and of sessions newer than the backup. Those files are lost after sandboxes start, so finish copying before anyone upgrades the sandbox chart.